**Custom verifier, not `axt-verify`. What breaks at key rotation?**

That depends on how your code decides which keys to trust for the Access Transparency transparency log (in beta).

* **Pinned fingerprints:** a verifier that pins the published key fingerprints needs the new fingerprint and its switch date before that date arrives. Anthropic announces planned rotations at least 30 days ahead, which is your window to ship the update.
* **Locally held key set:** a verifier that stores the verifier key set should fetch the set again whenever it meets a checkpoint signature whose key hash it does not hold.

In both designs, checkpoints you saved before the rotation remain valid starting points for the append-only proof.